A client that uploads a file to a self-hosted Claude Managed Agents server and later tries to download it again won't succeed, even on a fully configured server. Uploaded files also never reach workers that you start yourself, and Kubernetes sandboxes receive them only once copying is turned on. If the upload itself isn't possible, the server setting for the Files API hasn't been made yet, as the feature is off after installation.